A consensus projection of $45-48bn follows from two inputs: a market-size range of $15-22bn and an agreed compound annual growth rate of 16-17%. The starting value is the midpoint of the size range, $18.5bn. Six years of growth at 16% takes it to $45.1bn, and six years at 17% takes it to $47.5bn. This worked case shows the projection consensus method, consensus rate applied to size midpoint, from the "Calculation Verification Reference" in the pitch-deck skill of the Pitch Agent plugin in anthropics/financial-services.